An engineering lead runs an app that both drafts articles and does heavy research across several datasets. She is unsure whether one model should do everything.

Pressmaster, a thought leadership startup on the Claude Platform, described a split-model approach in Anthropic's case study: different tasks went to different Claude models. Claude Sonnet 4.6 handled most content generation and reasoning. Claude Opus 4.6 received the heavier reasoning work, namely research agents, workflows that combined multiple datasets, and any job where structured analysis under complexity was the limiting factor. The dividing line was the nature of the task. High-volume writing went to Sonnet 4.6, which CEO Raoul Plickat credited with balancing quality, speed and cost efficiency, and the complex analytical work went to Opus 4.6.